**Q: How do I get a list of my federation issuers into Terraform with Anthropic's provider?**

Use the `anthropic_federation_issuers` data source. It belongs to the Anthropic Terraform provider, which installs from the Terraform Registry as `anthropics/anthropic`, its only official source address. The data source lists federation issuers and returns them in `items`, a read-only Attributes List whose entries carry fields such as `id`, `name` and `issuer_url`.

```hcl
data "anthropic_federation_issuers" "all" {}

output "issuers" {
  value = data.anthropic_federation_issuers.all.items
}
```

The provider is in public beta, and Anthropic warns that there may be breaking changes that require updates to your configuration as development continues.